The `tasks` array on a `background_tasks_changed` message (`SDKBackgroundTasksChangedMessage`, TypeScript Agent SDK, Claude Code v2.1.203 or later) holds the complete set of live background tasks, not a list of differences. A host should overwrite its cached set with every payload. This is preferred to pairing `task_started` events with `task_notification` events, because after a missed event the next membership change puts the cache right.

```typescript
let liveTasks: { task_id: string; task_type: string; description: string }[] = [];

if (message.type === "system" && message.subtype === "background_tasks_changed") {
  liveTasks = message.tasks; // replace, don't merge
}
```